The draft-content skill, part of the marketing plugin in Anthropic's anthropics/knowledge-work-plugins repository, has the user specify a platform when requesting a social media post: LinkedIn, Twitter/X, Instagram or Facebook. It then calls for a format and length appropriate to that platform and a hook in the first line. Claude is also to suggest 3-5 relevant hashtags, include a call to action or engagement prompt, and use emoji in a way that suits both the brand and the platform.